**`client.organization().users()` (Anthropic Rust SDK)**

The users of an organization are handled by four methods on this accessor. There is no `create` method.

| Method | Request | Awaited type |
| --- | --- | --- |
| `retrieve(UserRetrieveParams)` | `GET /v1/organizations/users/{user_id}` | `OrganizationUser` |
| `update(UserUpdateParams)` | `POST /v1/organizations/users/{user_id}` | `OrganizationUser` |
| `list(UserListParams)` | `GET /v1/organizations/users` | `Page<OrganizationUser>` |
| `remove(UserRemoveParams)` | `DELETE /v1/organizations/users/{user_id}` | `UserRemoveResponse` |

Three of the four methods use the `{user_id}` path, while `list` uses the collection path without an ID.

```rust
// params: UserUpdateParams; awaiting returns OrganizationUser
client.organization().users().update(params).await
```